AI diligence statements, in which authors acknowledge how Claude or another AI tool contributed to their work and take responsibility for the result, make AI use transparent inside an organization. That transparency is key for an organization to become fluent with AI. Where disclosing AI use feels scary to people, the environment is unlikely to be conducive to transformation.